**Whose staff should be ready to review Safety Cases for a customer hosting their own bucket?**

I'm planning responsibilities before launch. We're the platform, and this customer will hold their own Enterprise Frontier Safeguards bucket.

The customer's staff. When a customer holds their own bucket under Enterprise Frontier Safeguards (EFS), their team reviews that customer's Safety Cases. Your part is to send the customer's traffic through a workspace linked to them alone. Their team can read the Safety Cases in the bucket as well as the Transcripts, which are readable copies of prompts and responses for requests that led to a Safety Case. Both show part of your prompts and instructions, so expect their team to see some of that text.